**Middleware signature and registration in the Claude API PHP SDK**

A middleware entry has the signature `function (RequestInterface $request, callable $next): ResponseInterface`, with both interfaces from `Psr\Http\Message`. The Claude API PHP SDK takes these functions as an array under `'middleware'` in `requestOptions:`. The version below adds the workspace header when the request lacks it and forwards the request with `$next`.

```php
use Anthropic\Client;
use Psr\Http\Message\RequestInterface;
use Psr\Http\Message\ResponseInterface;

$workspaceMiddleware = function (RequestInterface $request, callable $next): ResponseInterface {
    if (!$request->hasHeader('anthropic-workspace-id')) {
        $request = $request->withHeader('anthropic-workspace-id', 'wrkspc_...');
    }

    return $next($request);
};

$client = new Client(requestOptions: ['middleware' => [$workspaceMiddleware]]);
```